Two testers at an interior-design studio open its new video consultation feature at the same moment and each sees an empty room. The developer suspects they were never sent to the same place.

In Zoom Video SDK, the place is decided by one claim in the JWT (JSON Web Token) that authenticates each user: `tpc`, the topic or session name. The authorization reference in the partner-built Zoom plugin for Claude explains that `tpc` can be any string the developer chooses, giving `"room-123"`, `"consultation-abc"` and `"game-lobby-5"` as examples, and that all users who join with the same `tpc` value join the same session.

The developer compares the two tokens. To bring the designer and the client together, the server must put one identical string, such as `"consultation-abc"`, into the `tpc` claim of both.